Per-section XML tags are the output format of Anthropic's Python legal summarization example, which runs on Claude Opus 5.6. The prompt asks for bullet points nested inside a tag for each topic:

```text
<parties involved>
- Sublessor: [Name]
// Add more details as needed
</parties involved>
```

Since each topic sits between its own opening and closing tag, a post-processing step can parse out any one of them. The tags also give every summary an identical pattern, and the structure can be adapted to a different use case.